Listing an organization's tunnels, fetching one, archiving it, and revealing or rotating its token through `/v1/organizations/tunnels` in the Claude API all rely on deprecated calls. List Tunnels is a GET on that path, and Get Tunnel is a GET on `/v1/organizations/tunnels/{tunnel_id}`. The POST actions `/archive`, `/reveal_token` and `/rotate_token` beneath the tunnel path are Archive Tunnel, Reveal Tunnel Token and Rotate Tunnel Token. The beta reference marks each one Deprecated.